**Checking a condition that depends on the codebase**

Some checks can't be settled by one model call, because the answer sits in the project's files. When a Claude Code hook has to open files, search through code, and look over the codebase across several turns, the handler that fits is the agent hook, set with `type: "agent"`. It hands the job to a subagent with tools, where a prompt-based hook would make a single LLM call. Because agent hooks are still experimental and may change between releases, production workflows are better built on command hooks.